`~/.claude/file-history/`, `~/.claude/tasks/`, and `~/.claude/backups/` each hold Claude Code data that you give up by deleting them:

* `~/.claude/file-history/`: you lose checkpoint restore for past sessions, along with any `.env` copies from removed worktrees.
* `~/.claude/tasks/`: you lose your task lists, including any that are still in use.
* `~/.claude/backups/`: you lose the earlier copies from which `~/.claude.json` can be restored.